**Should I strip the chatty sentence that comes before the tool call when I rebuild the history?**

*It feels like noise, so I planned to keep only the call itself.*

Leave it in. With the Claude API, a response whose `stop_reason` is `tool_use` can carry a `text` block next to its `tool_use` blocks (the tool calls), as in this example:

```json
{
  "id": "msg_01Aq9w938a90dw8q",
  "model": "claude-opus-5-6",
  "stop_reason": "tool_use",
  "role": "assistant",
  "content": [
    {
      "type": "text",
      "text": "I'll check the current weather in San Francisco for you."
    },
    {
      "type": "tool_use",
      "id": "toolu_01A09q90qw90lq917835lq9",
      "name": "get_weather",
      "input": { "location": "San Francisco, CA", "unit": "celsius" }
    }
  ]
}
```

Your follow-up request keeps the earlier messages and then adds this whole `content` array, unchanged, as an `assistant` message. The `user` message with the tool result comes after that.